**Q: I use RevenueCat for my app's purchases. Can I manage it from inside Claude Code, or do I have to keep switching tools?**

You can manage it from Claude Code. The Claude marketplace lists a RevenueCat plugin at claude.com/marketplace/plugins/revenuecat, and it lets developers manage their RevenueCat in-app purchase backend directly from Claude Code. The listing sums up its purpose as "Set up RevenueCat, integrate it, and access data."

Platform coverage spans iOS, Android, and Web, so the same plugin applies whether your app ships on one of those or on several. It comes with slash commands for focused jobs, such as checking project configuration, and with agents for more involved tasks, such as setting up a project from scratch.